Deciding role by role who gets malicious-content checks on skills and plugins is possible in a Claude Enterprise organization that uses custom roles. The switch in organization settings covers everyone in the organization, and the finer control appears while a custom role is being created or edited. There, the capability named **Skill and plugin security scanning** is enabled for each role that should have access to skill and plugin scanning.